**I run the infrastructure but rarely open claude.ai. What should I ask a teammate to do so we can prove our Claude Enterprise MCP tunnel carries real traffic?**

Pick a member of your organization and give them three tasks. They open their connector settings in claude.ai and locate the connector for your MCP server, click **Connect** to sign in, and then ask Claude to use one of that connector's tools. Have them tell you as soon as the call happens, because your part is time-bound: within 2 minutes, search the log of the proxy (`mcp-proxy`) for `request completed`. The line whose `request_host` matches the connector's hostname shows your server's response in `status`.